**Debugging a rejected storage call from TypeScript**

A TypeScript developer sends an Admin API request for Enterprise Frontier Safeguards (EFS, beta) customer-owned storage, and the API refuses it. Inspecting the text of the SDK's error is the way in, because that text holds the entire response body. The same approach works in the Python, C#, Go, Java, PHP and Ruby SDKs, though not in Rust, whose error text lacks the body. Within the body, the item to find is `error.details.error_code`.